Text of up to 5,000 characters can accompany a new plugin in a Claude Enterprise organization. It shows in claude.ai's version history and comes back on the version, and it travels in the optional `release_notes` field. Choosing a destination is optional too: `marketplace_id` points to an organization-owned `manual` marketplace, and omitting it uses the library marketplace, created the first time it is needed. The content goes in `files[]`, as one `.zip` or `.plugin` archive or as separate parts for each file. All three are `multipart/form-data` fields of the Plugins API's `POST /v1/organizations/plugins`.